**Reviewing a teammate's PR for a Claude Managed Agents agent that refactors code. They turned on every prebuilt tool "just in case." Should I push back?**

Push back on the web tools. The recommended setup for Claude Managed Agents enables the prebuilt tools through `agent_toolset_20260401`, disables `web_fetch` and `web_search`, and sets `auto` as the toolset's permission policy:

```json
{
  "tools": [
    {
      "type": "agent_toolset_20260401",
      "default_config": { "enabled": true, "permission_policy": { "type": "auto" } },
      "configs": [
        { "name": "web_fetch", "enabled": false },
        { "name": "web_search", "enabled": false }
      ]
    }
  ]
}
```

That leaves `bash`, `read`, `write`, `edit`, `glob` and `grep` available for the refactoring. A web tool should be turned on only when the job needs it, and "just in case" doesn't meet that bar.